# Troubleshooting: Office agents spans have no `user.email`

**Applies to:** Office agents (Claude's add-in for Excel, Word, PowerPoint and Outlook) in a direct provider deployment on Amazon Bedrock, Google Vertex AI or a gateway, with a custom OpenTelemetry collector configured.

**Symptom:** Spans, the timestamped records of each turn and tool call, reach the collector, but a filter on `user.email` returns nothing. Switching the filter to `user.account_uuid` also returns nothing.

**Cause:** This is expected behavior. A custom collector receives all span attributes with nothing redacted or filtered, so the values were not stripped out. In a direct provider deployment the add-in has no Claude.ai user identity, and neither attribute is present on the spans. Filtering on those two attributes is the method for Claude.ai deployments.

**Resolution:** Replace the user filter with a session filter, and take the identity from your own logs.

First, filter by `session.id`. One value corresponds to one continuous add-in session, which is the unit that you attribute to a person.

Next, correlate that session with one of these identity provider logs:

- Entra sign-in events
- Gateway access logs
- The request log of your bootstrap endpoint

The bootstrap endpoint is a service that your organization stands up for the add-in, and the claude-for-msft-365-install plugin for Claude Code walks through creating one. Its request log works for attribution because the endpoint receives the user's Entra ID token as a Bearer header.

Anthropic has no second copy of the spans to consult. When a custom endpoint is configured, telemetry goes exclusively to your collector and spans aren't dual-sent to Anthropic.